**Switching a public channel to private**

A museum's exhibition channel got crowded with onlookers, so Noor, the curator, plans to limit it to her core team. She wonders whether Claude will keep working there and remember the loan schedule.

Making a public Slack channel private is safe for that goal, because it deletes no Claude Tag data. Claude Tag is Claude working in Slack, and its memory includes notes for each channel plus workspace notes saved from public channels. After the switch, Claude archives the channel's earlier sessions, and an archived session keeps its full transcript. Claude keeps responding, and the channel's notes stay with the channel.

The change doesn't reach backward into workspace memory. Workspace notes that Claude saved from the channel while it was public stay shared after the channel becomes private.